**Q: What cleanup does a download URL need? I currently escape the quotes and pass the rest through.**

Reverse that. For download entries in the Claude API's browser use tool (`browser_toolset_20260801`), which go in `state_changes` of your `browser_state` block, escaping is the API's job. It surrounds `url`, `path` and `error` with double quotes and escapes any double quotes or backslashes inside, so you shouldn't pre-escape those three values.

Sanitizing is your job. The remote server supplies the `url`, and once redirects finish it frequently has signed credentials in its query string. Remove any query parameters you don't want in Claude's context, and sanitize the value before you report it. Apply the same care before building a filesystem path from it.